These Kubernetes Secrets can hold credentials in a Helm install of the Claude Enterprise MCP tunnel stack, where CA means certificate authority:

| Secret | Contents |
| --- | --- |
| `mcp-tunnel` | CA and server certificate, stored by setup |
| `tunnel-connect` | Connect token |
| `tunnel-setup` | Setup token |
| `tunnel-ca` | Your own CA |
| `tunnel-tls` | Your own server certificate |

Replacing a connect token or your own CA changes a name, so list the actual names:

```bash
kubectl -n mcp-tunnel get secrets
```